Passing Gate 3 in the claude-for-manufacturing plugin's RFQ-to-quote chain applies only to the `lines` and `revision` named in its record. That record is one entry in the intake form's `gates_passed` list, where every gate from 1 to 4 is logged with `gate`, `by` and `at`. A halted inquiry must also say who or what is holding it, for example "Example Valve: answers to questions 2 and 5", in `waiting_on`. The Chain 1 step where it stopped, null whenever the inquiry is running, is held in `paused_at_step`.